**Public Bot** is a toggle on the Bot tab of the Discord Developer Portal, and it decides who may add a bot to new servers. It is on by default. With the toggle off, only the owner's own account can install the bot. For the Claude Code Discord plugin, which connects a Discord bot to Claude Code, this toggle is the first access gate. Discord itself enforces it; the plugin's process plays no part in that check.